Outliers, unusual patterns and potential fraud in trial data can be detected with statistical methods applied remotely. In Anthropic's clinical-trial-protocol skill (GitHub repository anthropics/healthcare), this work is called central monitoring, a real-time review of electronic case report form (eCRF) data that concentrates on key data points. Findings from visits travel by a different route under the same Section 10.7 guidance: the sponsor gets a monitoring visit report written by the monitor after every visit, while the site is given the findings, answers any issues and is followed up on its corrective actions.